**When terminal `ssh` rejects an unfamiliar host key with no question**

Sometimes, while you troubleshoot a host key that Claude Desktop refused, `ssh` in a terminal offers no prompt and simply rejects a key that it doesn't know. The trusted key then has to come by another route than the connection under test: ask the person who manages the machine that `ssh` names. What you need from them is that machine's `known_hosts` line. Put it in the `known_hosts` file on your computer, set its hostname to the name that `ssh` printed, and repeat the `ssh` command.